An operations analyst is asked by a colleague what he really gets done with AI. He can recall a few examples, but he cannot say which kinds of work come up most or how well they turn out.

The task-profile skill answers this from his own history. It is one of two skills in AI Adoption, a plugin listed in the Claude marketplace. task-profile mines a user's Claude Code and Cowork sessions into a structured task profile that shows three things: what the user does with AI, how often, and how successfully.

The sessions it reads are the same ones analyzed by token-doctor, the plugin's other skill. The two differ in what they report: token-doctor diagnoses where spend goes, while task-profile describes the tasks themselves. Because the analyst's question is about his work, its frequency and its success, task-profile is the skill that fits.